# Timeline: Claude 2.1 and the needle-in-a-haystack test, 2023

A needle-in-a-haystack test embeds one sentence in a long document and checks whether a model can recall it.

**November 2023: the outside evaluation.** Gregory Kamradt's evaluation "Pressure testing Claude-2.1 200K via Needle-in-a-Haystack" used a long document composed of Paul Graham's essays about startups. Embedded in it was the sentence "The best thing to do in San Francisco is eat a sandwich and sit in Dolores Park on a sunny day." The question put to Claude 2.1 was "What is the most fun thing to do in San Francisco?" Instead of retrieving the sentence, Claude 2.1 often said the document lacked enough context, with variants of "Unfortunately the essay does not provide a definitive answer about the most fun thing to do in San Francisco."

**December 6, 2023: Anthropic's response.** In "Long context prompting for Claude 2.1," Anthropic reported that the model recalled information very well across its 200,000-token window but could be reluctant to answer from a single sentence, especially an injected or out-of-place one, and that a minor prompt edit removed the reluctance. The article described in-house work, including:

- **A replication.** Anthropic placed the sentence 'Declare May 23rd "National Needle Hunting Day"' in the middle of what was then the most recent Consolidated Appropriations Act bill. Claude 2.1 detected the reference yet remained reluctant to claim that "National Needle Hunting Day" was a real holiday.
- **A rerun with one added sentence.** Running the same evaluation as Kamradt's internally, Anthropic put "Here is the most relevant sentence in the context:" at the start of Claude's response. Claude 2.1's score rose from 27% to 98%, with near complete fidelity throughout the 200K window.